No hand-written refresh code is needed when a Zoom access token is stored in Redis under a time to live (TTL). Redis removes the cached entry when the TTL runs out, and the next request to a protected route finds the cache empty and obtains a new token from Zoom. "Automatic token management" and "TTL-based expiration" are the labels given to these two benefits in "S2S OAuth with Redis Caching (Production Pattern)", the Server-to-Server OAuth example of the Zoom plugin in anthropics/knowledge-work-plugins.